Priya maintains an MCP server for a company that sells accounting software. Customers reach it from Claude, and she keeps emailing them a folder of instructions and templates for the month-end close, which goes stale in their inboxes. She wants the server itself to hand that material to Claude.

Skills over MCP fits this need. It lets an MCP server give Claude skills, each one a folder holding a `SKILL.md` file and any supporting files. The feature uses the MCP Skills extension, whose identifier is `io.modelcontextprotocol/skills`. Priya serves MCP revision 2026-07-28, puts that identifier under `capabilities.extensions` in her `server/discover` response, and answers `skills/list`, `skills/get`, and `resources/read`. The skills then load in supported Claude Code setups and in eligible Claude chats through connectors. Some chats and setups can't load skills, though they can still get her tool list.